**`max_tokens` and effort: two levers for cut-off responses**

`max_tokens` must leave room for both the thinking and the answer in a Claude API request. When a request migrated from extended thinking to adaptive thinking runs out of that room, its response ends with a `stop_reason` of `max_tokens`. Either of two changes addresses it. Raise `max_tokens`, or lower the level in `output_config.effort`, the field that controls thinking depth in adaptive mode. A Claude Sonnet 4.6 request with `max_tokens=16000` and effort `"high"`, for instance, can get a larger limit or a lower level.